The `planning-goals` skill in Anthropic's anthropics/commerce-agents repository tells Claude to count a plan step as covered only once a search in the current conversation has returned its item. The rules for empty results and for stated constraints apply per step. A sole match that costs more than the step's share of the budget stays on the step, marked over budget. A step counts as a gap only after a search broad enough to have found its item.